A developer writing a Python study-buddy app keeps each chat in a list and wants a condensed version of it when a student finishes a topic.

On-demand compaction, a beta Claude API feature that returns a summary in place of a reply, takes one call in the Python SDK:

```python
import anthropic
from anthropic.types.beta import BetaMessageParam

client = anthropic.Anthropic()

history: list[BetaMessageParam] = [
    {"role": "user", "content": "Explain photosynthesis."},
    {"role": "assistant", "content": "Plants turn light, water, and CO2 into sugar."},
    {"role": "user", "content": "Now quiz me on it."},
]

response = client.beta.messages.create(
    model="claude-opus-5-6",
    max_tokens=16000,
    betas=["compact-2026-09-04"],
    messages=history,
    compaction={"type": "summarize"},
)
```

The call goes through `client.beta.messages.create`, and `betas` supplies the required header. The history is typed as a list of `BetaMessageParam`, which comes from `anthropic.types.beta`. The `compaction` argument is what asks Claude Opus 5.6 for the summary.